"Using Claude Code: session management and 1M context" is a guide that Anthropic published on April 15, 2026. Its author, Thariq Shihipar, is a member of technical staff at Anthropic who works on Claude Code. The guide opens by announcing that Anthropic had released `/usage`, a new slash command that helps people understand their usage of Claude Code. According to the guide, the command was informed by a number of conversations with customers, in which one theme kept returning: users vary a great deal in how they manage their sessions, especially since the update to 1 million context.